An analyst at a boutique investment bank keeps a growing list of possible buyers for a client's business. The list needs to be started, revised as the mandate changes, and extended with researched details on each entry. She wants to know whether she can do that upkeep in Claude.

The Grasp connector for Claude, which covers private-market research, has five tools for building and changing tables:

```
grasp_create_table
grasp_import_table
grasp_compose_table
grasp_update_table
grasp_add_research_column
```

Their names indicate the operations. `grasp_create_table`, `grasp_import_table` and `grasp_compose_table` create, import and compose a table, `grasp_update_table` updates one, and `grasp_add_research_column` adds a research column. These tools fit her work because Grasp's listing in the Claude marketplace says the connector builds target, buyer and transaction lists and refines them with structured research.